`<system_warning>` is the tag in which the Claude API reports remaining context capacity to Claude Sonnet 4.5 and Claude Haiku 4.5 after each tool call. An example:

```xml
<system_warning>Token usage: 35000/200000; 165000 remaining</system_warning>
```

Here 35000 of the 200000 tokens in the context window are used and 165000 are left. The update is part of context awareness, the automatic tracking of remaining context that only these two models have. The API injects the tag; it is not something a developer includes in a request. Claude Sonnet 4.5 is retired on Anthropic-operated platforms, and partner-operated platforms schedule retirement separately.